A solutions engineer at a credit union has combined several existing Model Context Protocol (MCP) features into a design that works well, without changing the protocol. He would like others to reuse it and wonders whether it should become everyone's rule.

The MCP Financial Services Interest Group (FSIG) is the right audience for the design, though not for the mandate. The group collects cross-institution use cases, documents common constraints, and shares public examples of how existing MCP primitives and complementary implementation patterns can be combined within the current spec. For interoperability across institutions, it identifies reusable patterns and gaps while avoiding institution-specific prescriptions and duplicative protocol development. He should present the design as a publicly shareable example, point out the parts that other institutions could reuse and any gaps he noticed, and leave out prescriptions peculiar to his credit union.